**Worked example: an adult whose account belongs to a family group**

Daniel is 20 and wants to use the Claude mobile app on his iPhone. Anthropic requires all users to be at least 18 years old to create and use a Claude account, so he is old enough. Even so, the app shows him the minimum age requirement message when he tries to sign up.

His first question is where the age came from. The age information that the Claude mobile app's check relies on is managed through the user's Google account or Apple Account. For Daniel, it is his Apple Account.

He then remembers that his mother created that account years ago and that it is still part of Apple Family Sharing. This matters because, when an account belongs to a family group such as Apple Family Sharing or Google Family Link, a parent or guardian may have set the age at the time the account was created. Daniel may need to work with his mother to review the account information or to update it, so he asks her to look at it with him.

For help with an age he believes was reported incorrectly, Daniel needs the appropriate support team for his device. Anthropic is the wrong place to send the correction, because it cannot change app store account information.

A user whose age is managed through a Google account in Google Family Link would reason the same way, involving the parent or guardian who set up that account.